In Rust, support for Claude Models on Google Cloud (Google managed) is switched on with a Cargo feature of the main SDK crate. Running `cargo add anthropic --features vertex` adds the `anthropic` crate with that feature enabled. A second command, `cargo add tokio --features macros,rt-multi-thread`, brings in `tokio` alongside it. With both in place, the type to use for calling Claude on this offering is `vertex::Client`.